Four reference files hold the supporting material for the math-olympiad skill in Anthropic's claude-plugins-official repository:

- `references/verifier_patterns.md` contains the 12 adversarial checks.
- `references/adversarial_prompts.md` contains ready-to-use verifier prompts.
- `references/presentation_prompts.md` contains beautification prompts and a LaTeX template.
- `references/model_tier_defaults.md` contains per-model configuration.

The first two serve the verifiers that attack a proof, the third serves the step that polishes a verified proof, and the fourth covers settings by model.